**Q: Is everything in the openshell-policy directory MIT-licensed?**

Not everything. The openshell-policy quickstart is MIT-licensed, like the rest of Anthropic's claude-quickstarts repository, with the terms in the `LICENSE` file. It also includes NVIDIA OpenShell material that stays under the Apache License 2.0, as its `NOTICE` file records. Two pieces are marked Apache-2.0 in the project's directory listing. One is OpenShell's policy advisor guide in `openshell-skills/`, which is part of the sandbox image and tells the agent how to propose a rule. The other is OpenShell's protocol files in `third_party/openshell/proto/`, from which the gRPC client is generated.